# Worked example: ranking five experiments with Claude

This example follows an exercise from AI Fluency for Scientists, the beta Claude Academy course for life scientists.

**Starting point.** A bench scientist has already told Claude about her research, her methods and her goals. The course puts that step early because AIs tend toward generic answers when they lack context about a person's work, and it shows how to make the context last from one session to the next. In her course chat, Claude has proposed five experiments.

**First attempt.** She asks in that chat:

```
Of the experiments we brainstormed, which is the best to start with?
```

Claude names one. The course describes such a pick as the likeliest answer, resting on assumptions that she cannot yet see.

**Second attempt.** Staying in the same chat, she asks for a prioritization model, meaning a ranking of the options with its assumptions listed and open to change:

```
Build me a prioritization model for my five experiments that I can edit. List the assumptions you are making. Let me change any assumption to see how the ranking changes.
```

**The test.** She reads through the assumptions, finds one that is wrong for her situation and corrects it. Then she looks at whether a different experiment has moved into first place.

**What differed.** Both prompts concern the same five experiments and draw on the same context. The first returns a conclusion alone, while the second returns something she can inspect and edit. How a question is posed changes how Claude arrives at its answer, and for a decision that matters, such as which experiment to run first, the second form lets her validate how the ranking was reached.